Before a new matter is set up in claude-for-legal's corporate-legal plugin, its proposed name is checked against both open and closed matters. Claude looks in two places:

```
matters/<slug>/
matters/_archived/<slug>/
```

A match in either location means the user is asked to pick another name. These names are called slugs, and the `matter-workspace` skill requires them to be lowercase and hyphenated, as in `zenith-renewal`.